**Q: Does modifier-clicking a file path in Claude Code do the same thing in Ghostty as in the VS Code terminal? I use both.**

The gesture matches, but the handling differs. With Claude Code's fullscreen rendering (research preview) on macOS in Ghostty or Warp, holding `Cmd` and clicking a file path opens the file beside the conversation when Claude Code can show it there. That side view, available in v2.1.335 or later, shows files from your working directory and needs a git repository and a terminal at least 110 columns wide.

In the VS Code integrated terminal and similar xterm.js-based terminals, Claude Code defers to the terminal's own link handler. You still hold `Cmd` on macOS, or `Ctrl` on Linux and Windows, and click, but the terminal handles the link.